**Our team gets so many signals from our data systems that we can't tell what needs action. I heard Anthropic's data engineering webinar covers using Claude to sort through that. Is that right?**

You heard correctly. One of the stated lessons in Anthropic's on-demand webinar "Claude Code for Data Engineering" is how to design a triage workflow powered by Claude. Triage here means sorting incoming signals by what needs attention. The workflow aggregates operational signals, filters out the noise among them, and makes the action items clear. Anthropic's own wording is "a Claude-powered triage workflow that aggregates operational signals, filtering out noise and elucidating action items."